A music teacher's Claude profile has become a jumble of rhythm games, ear-training drills, and theory quizzes. He has been prefixing titles with "RHYTHM" and "EAR" so that students can tell them apart.

Collections group the artifacts on a Claude profile, which is in beta on Ultra plans. To sort his work:

1. Open the three-dot menu on an artifact on the profile.
2. Select "Add to collection."
3. Pick a collection or "New collection."

He can have up to 20 collections, with up to 100 artifacts across them. An empty collection shows only to him. Adding or changing collections requires a paid plan, and collection names are checked against Anthropic's rules for profiles.